**Failure cases under async tools**

Async tools, a beta Claude Managed Agents session setting that lets the agent work while its tool calls run, give the client four failure cases to cover:

1. A tool result fails to send.
2. The event stream ends early.
3. A model refusal or an error stops the agent while the scripts it wrote to make its calls stay open.
4. The server closes a tool call while the client's code is still running it.

Answering call events covers the normal path, and each of these cases needs its own handling on top of that.